A plant manager has just received a map of his shop floor in the morning report, and he wonders whether he can leave it open all day to watch machines stop and start, or use it to measure space for a new lathe. Neither use fits. The floor view in the Claude for Manufacturing plugin's daily-production-report skill has three stated limits. It is not live: it shows the state at the last data export and says so. It is not to scale, because positions are approximate. It also does not replace the OEE table, which stays below the drawing and carries the three OEE components (availability, performance and quality) for every asset. For an asset's full breakdown, he reads that table.